A board game rules assistant cuts each rulebook into short passages for lookup. A passage such as "Discard two cards, then end your turn" never says which game it belongs to, so the developer wrote a script that glues the title and chapter onto every passage.

Contextualized chunk embeddings replace that script. They are chunk-level vectors that capture the full document's context without manual metadata augmentation. Anthropic offers no embedding model, so a Claude Platform developer gets them from a provider such as Voyage AI by MongoDB. The current model is `voyage-context-4`, optimized for general-purpose and multilingual retrieval quality, and `voyage-context-3` is its predecessor. Both are called with `contextualized_embed()`.

The token limit depends on one setting. With `enable_auto_chunking` set to `true`, these models accept up to 120,000 tokens. Without it, all inputs together cannot exceed 32,000 tokens, which a thick rulebook could pass.